Sam has inherited a library help bot built on the Claude API. His lead asked him to stop the model from rereading the same material on each call, and he is unsure which part of a request can be reused or how to say where that part ends.

Prompt caching stores content the model has already seen so later calls don't reprocess it, and two terms describe how. The prefix is the part at the start of the prompt that repeats from call to call, including the tools, the system prompt and prior messages. The cache breakpoint is the marker for how much of the prompt to cache, and the prefix ends there.

Sam can have the breakpoint placed for him by adding a single top-level `cache_control` to the request, or he can place up to four explicit breakpoints himself.